**Four published limits on workflow runs**

Workflow run limits in Claude Managed Agents (beta) govern the background executions of programs that agents write to run other agents. Four are published:

- Threads working at once in one run: 64, a figure the API doesn't guarantee.
- Agents a workflow starts over the run's whole life: 1,000.
- Run lifetime: 24 hours by default, or the lifetime the agent sets.
- Runs open at once in a session: 10 by default.

The first three apply to a single run, and the fourth applies to the session.